Client ID Metadata Document (CIMD / SEP-991) support came to MCP OAuth in Claude Code 2.1.81, for servers without Dynamic Client Registration. The same release changed plan mode so that the "clear context" option is hidden by default. Users of Anthropic's terminal coding tool who want the option back can restore it with this setting:

```json
"showClearContextOnPlanAccept": true
```